Section 9.2, Sample Size Determination, of the clinical trial protocol template in the anthropics/healthcare clinical-trial-protocol skill asks how many participants a trial must recruit, screen and enroll so that it has adequate power to test its key hypotheses. Beyond the numbers themselves, the protocol should supply all the information needed to validate the calculations and to judge whether enrolling and following that many participants is feasible.